Truncated output, a custom stop string, and a pending tool call all end generation in the Claude Messages API, yet they ask for different reactions. Truncation calls for a higher limit or a continuation, and it is reported as `stop_reason: "max_tokens"`. A custom string calls for checking which one fired, and the value is `"stop_sequence"`. A request for your code to execute a tool and return the result shows up as `"tool_use"`. When Resumable Messages, in beta, is enabled, use its handling for the truncation and tool cases.